A QA lead wants Claude to run shell commands and read files during an automated check, but he does not want it fetching pages from the web. He asks how to write both halves of that rule in one place.

The README of the Claude Code Base Action (`anthropics/claude-code-base-action`), the GitHub Action that runs Claude Code in workflows, shows this in its inline settings example. Tool permissions go in a `permissions` object inside the `settings` JSON, and that object holds two lists, `allow` and `deny`:

```yaml
settings: |
  {
    "permissions": {
      "allow": ["Bash", "Read"],
      "deny": ["WebFetch"]
    }
  }
```

Here `Bash` and `Read` appear under `allow`, while `WebFetch` appears under `deny`, which matches what the QA lead described. Each list is a JSON array of tool names.